**Clients: where every Anthropic SDK program begins**

A client is the object through which a program reaches the Claude Messages API. In the Java, PHP, Ruby and Rust starter programs, no key appears in the code that creates it. The SDK reads `ANTHROPIC_API_KEY` automatically, and after `ant auth login` it uses the CLI sign-in unless that variable is set.

Java and Rust obtain the client from a factory function. In Java it is `AnthropicOkHttpClient.fromEnv()`, with the class imported from `com.anthropic.client.okhttp.AnthropicOkHttpClient`. The types used alongside it, `Message`, `MessageCreateParams` and `Model`, belong to a separate package, `com.anthropic.models.messages`.

Rust's counterpart is `Client::from_env()?`, called inside an async entry point:

```rust
#[tokio::main]
async fn main() -> anthropic::Result<()> {
    let client = Client::from_env()?;
    // build and send the request here
    Ok(())
}
```

Its companion types, `MessageCreateParams`, `MessageParam` and `Model`, are imported from `anthropic::types::messages`.

PHP and Ruby use an ordinary constructor and then pass the request fields straight to `create`, with no builder object. In PHP, with `Anthropic\Client` and `Anthropic\Messages\Model` imported, a call to `claude-opus-5-6` uses named arguments:

```php
$client = new Client();
$message = $client->messages->create(
    model: Model::CLAUDE_OPUS_5_6,
    maxTokens: 1000,
    messages: [['role' => 'user', 'content' => 'What is a haiku?']],
);
```

Ruby expresses the same request like this:

```ruby
client = Anthropic::Client.new
message = client.messages.create(
  model: Anthropic::Model::CLAUDE_OPUS_5_6,
  max_tokens: 1000,
  messages: [{role: "user", content: "What is a haiku?"}]
)
```

The token limit is spelled `maxTokens` in the PHP call and `max_tokens` in the Ruby call.